**Summarizing history while the SDK runs your tool loop**

An agent whose tools are executed and answered automatically by the Anthropic SDK is using the tool runner. When that agent's Messages API conversation should have its earlier messages swapped for a summary by Claude (on-demand compaction), the developer does not have to send the compaction request personally. A method on the runner sends it after the turn in progress and its tool calls have completed, and this method is the tool runner compaction helper.